In Anthropic's corporate-legal plugin (anthropics/claude-for-legal), the `/cold-start-interview` skill has a branch for a solo or small firm without a hierarchy. It tells Claude to skip or reframe internal escalation-chain questions, replacing "who approves above your authority" with "when do you bring in outside counsel for a second opinion." The `**Escalation:**` line in `## Company profile` of the config is then written around consultation triggers, meaning an outside counsel firm or a named senior colleague, not internal approval levels. The M&A module's "deal lead" question still applies.